Olu is a hobbyist writing a Windows program for weekly board-game nights with distant friends. He turned on video in his code and expected everyone's faces to appear, but only his own camera came on.

His program, built on the Zoom Video SDK for Windows, makes this call:

```cpp
videoHelper->startVideo()
```

The video-sdk/windows skill in the partner-built Zoom plugin explains that helpers control only your own streams. The call above starts your camera and does nothing to display anyone else. To see other participants, the app must subscribe to their Canvas, where the SDK renders to the app's window, or their Pipe, which delivers YUV frames. The skill says to subscribe in the `onUserVideoStatusChanged` callback, since video may not be ready when a user joins. Its `concepts/singleton-hierarchy.md` document is the reference it points to for this rule.